**`head`, `tail` and no-match exit codes in Claude Code 2.1.144**

`head` and `tail` file views began to satisfy Claude Code's read-before-edit check in version 2.1.144 (May 19, 2026). In the same release, exit code 1 from `egrep`, `fgrep`, `git grep` or `git diff`, the "no matches" result, stopped being reported as a command failure. Both changes were made to cut down on spurious tool errors during search.